A seed-catalog company wants an agent to rewrite 600 plant descriptions, and its developer has added a cost-sheet row called "orchestration fee per job." That row can be deleted.

The fit is dynamic workflows in Claude Managed Agents, in beta on every model with the `managed-agents-2026-04-01` header. The session's agent writes a workflow, a program that runs many agents and combines their results, and each execution is a workflow run. A run carries no price of its own. The company pays for the tokens that the run's agents use, at each model's rates, just as it does for the session's other tokens.

The estimate should therefore be built per model; even a cache read is priced differently from one model to the next. Tokens aren't necessarily the session's only charge, and Claude Managed Agents pricing covers the rest.